Tearing down everything in a Terraform folder is the normal cleanup at a poetry workshop platform, but this folder holds an Amazon S3 bucket with data the team still wants. The bucket was customer-owned storage for Enterprise Frontier Safeguards (EFS), a Claude Platform beta, and the goal is only to end Anthropic's access.

The way to keep the data is to remove just the bucket's IAM roles and their policies. After the storage destination's delete finishes, or the Anthropic account team gives the word, the developer goes to the folder with the bucket's Terraform file and runs the removal command printed in that file's header, using the region and values from setup.

A later Terraform apply creates the roles again. Until they're back, the bucket must not be selected for any workspace.